**Staying signed in to work and personal accounts in Claude Code**

Two accounts can remain logged in to Claude Code side by side when each has a configuration directory of its own, holding separate settings, separate session history, and a separate claude.ai login or API key. This doesn't isolate two Claude Console sign-ins that have no API key, since those are stored outside the directory. To pick an account at startup, set `CLAUDE_CONFIG_DIR` to its directory:

```bash
CLAUDE_CONFIG_DIR=~/.claude-work claude
```